Priyanka maintains her company's collection of internal plugins in a public GitHub repository. Before she hooks it up to the organization's claude.ai workspace, she wants a dry run that tells her whether the contents would be accepted, with nothing left connected if the answer is no.

The Plugins API, available to Claude Enterprise organizations, has an endpoint for this: Validate Plugin Marketplace Repository, called with `POST /v1/organizations/plugin_marketplaces/validate_repository`. It checks whether a plugin marketplace held in a public GitHub repository would synchronize into claude.ai, and it neither connects the marketplace nor stores it. Priyanka sends the repository's URL in `repository_url` and reads the report that comes back.

Her colleague has the same marketplace directory only as a `.zip` file. That case belongs to the sibling endpoint, Validate Plugin Marketplace Archive, which checks an archive instead of a repository.